**Q: I'd guess owners on the Claude SMB Tour mostly asked Anthropic for new product features. Is that what the feedback showed?**

It showed something else. Attendees of Anthropic's Claude SMB Tour workshops asked for a shared repository of peer use cases more often than for any product feature. In the exit surveys, the most-cited highlight after the guided build session was hearing how other owners had solved the same problem. Owners grouped up by industry, traded numbers and asked for the attendee list. Lina Ochman, Anthropic's Head of U.S. SMB, concluded on September 10, 2026: "The most effective teacher for a small business owner is another small business owner using AI to tackle similar challenges."